**Q: I'm new to Grafana alerting. Which API calls manage where notifications get sent, when they're quieted, and what the messages say?**

The grafana-api skill (grafana plugin, anthropics/claude-tag-plugins) lists three kinds of resource for this.

Contact points each have a `uid`, `name`, `settings` and a `type` such as `slack`, `email`, `pagerduty` or `webhook`. List or create them with `GET/POST /api/v1/provisioning/contact-points`, and update or delete one with `PUT/DELETE /api/v1/provisioning/contact-points/{uid}`.

Mute timings are time windows where notifications are suppressed. They live at `GET/POST /api/v1/provisioning/mute-timings`.

Notification message templates are listed with `GET /api/v1/provisioning/templates`, and one template is created or updated with `PUT /api/v1/provisioning/templates/{name}`.